# Briefing for Supervising Counsel: Two Research Rules in wage-hour-qa

**Background.** The wage-hour-qa skill belongs to the employment-legal plugin in Anthropic's anthropics/claude-for-legal repository. It calls "It depends" true but unhelpful, and seeks to replace it with an answer for one jurisdiction, backed by cited primary sources and flagged when human judgment is needed. Since thresholds, exemption criteria and final-pay timing shift frequently and vary by state, the skill declines to state rules from memory. Two named rules put that position into practice.

**"Research before answering."** Claude is instructed to find the rule currently in force and to cite the controlling primary source, whether a statute, regulation, wage order or case, with a pinpoint cite. The answer notes the effective date and whether the rule was recently amended, is indexed, or is in litigation. The rule itself is stated in a single paragraph tied to the cite. Where the current law cannot be verified, Claude is to say so and flag the point for attorney verification.

**"No silent supplement."** This rule covers the case in which Westlaw, CourtListener or a firm platform yields few or no results. Claude is to report the findings and halt, then offer a broader query, another research tool, a web search tagged `[web search — verify]`, or an unverified flag with no further work. Web results and model knowledge may not fill the gap without asking, which leaves the choice about weaker sources with a lawyer.

**Illustration.** Payout of accrued PTO is a topic where both rules matter. The skill observes that some jurisdictions mandate payout, others defer to policy, and others depend on accrual-plan design, so the state rule and any accrual-cap or use-it-or-lose-it carve-out must be researched.